External Agents, the Notion feature built on Anthropic's Claude Managed Agents, streams each session from Managed Agents into Notion's client. Users are not aware that this is happening, according to Notion product manager Eric Liu. What they see is Claude writing files, writing Notion pages, updating things and commenting, doing everything that teammates and other agents can do in the workspace.